For a trademark sign (™) in a Word document generated with the `docx` library, the code is `"2122"`; the registered sign (®) is `"00AE"` and the copyright sign (©) is `"00A9"`. A degree sign (°) uses `"00B0"` and a bullet character (•) uses `"2022"`. The check mark (✓) is listed as `"F070"` and the cross (✗) as `"F0FC"`. All seven pairings appear in the Symbols entry of the DOCX Library Tutorial's quick reference, in Anthropic's resume-generator demo (claude-agent-sdk-demos).